**Version 0.71.0 of the Anthropic TypeScript SDK**

Version 0.71.0 of the Anthropic TypeScript SDK (`anthropic-sdk-typescript`) was released on 2025-11-24. It added API support for one model and four feature areas:

- Claude Opus 4.5
- Effort
- Advanced tool use features
- Autocompaction
- Computer Use v5

The preceding release was 0.70.0 (2025-11-18), and the following one was 0.72.0 (2026-01-29).